A test engineer scans Claude Code output all day for what passed and what broke. In her terminal the good news and the bad news look too alike, and she has taken to rereading every line to be sure.

She can set these colors herself with a Claude Code custom theme, a JSON file in `~/.claude/themes/` with an `overrides` map. Four status tokens signal state:

- `success` colors success messages and passing checks.
- `error` colors error messages and failures.
- `warning` colors warnings, caution messages, and the auto mode indicator.
- `merged` colors merged pull request status.

```json
{
  "name": "Clear status",
  "base": "light",
  "overrides": {
    "success": "#0369a1",
    "error": "#b91c1c",
    "warning": "#a16207",
    "merged": "#7e22ce"
  }
}
```

Because `warning` also drives the auto mode indicator, her new caution color appears there as well. She activates the theme through `/theme`.